**Q: Session's running on my desktop, I need to step away. Can I steer it from my phone or a browser?**

Yes. Run `/remote-control` in Claude Code, which lets you control a local session from your phone or the web. If you want this for every session and not just the current one, open `/config` and turn on "Enable Remote Control for all sessions".

Remote control is off by default, and your organization's policy may disable it. A "not available" response likely means that your admin has not enabled it for your workspace.

It is a different feature from `/teleport`, which continues a cloud session on your machine. `/remote-control` is for steering a local session from elsewhere.